# Troubleshooting: a turn was cut short in a Claude Desktop SSH remote session

**Symptom.** A user left Claude working in an SSH remote session, where the Claude Code engine runs on the host, and returned to find the turn (Claude's work until it finishes responding) unfinished.

**Cause 1: a time limit.** On a Linux host with a time limit, the engine ends when the limit is reached, and a running turn can be lost with it.

**Cause 2: the host ends processes at logout.** On such hosts the remote server and the engine end together with the SSH connection that started them. Linux behaves this way when systemd-logind's `KillUserProcesses` is `yes` for the SSH user. Ask the host's administrator to exempt that user, for example through `KillExcludeUsers`.

**Cause 3: the app couldn't rejoin after a quit.** When the user reopens the session, Claude Desktop rejoins or replaces the engine, unless it refuses to start the session. Rejoining lets a running turn go on. If rejoining isn't possible, as after some app updates or a managed configuration change, the app ends the engine and starts a fresh one from the transcript on the host. Finished turns appear in full, and a running turn is cut short.

**Cause 4: a managed configuration change.** On launching and reaching the host, Claude Desktop can end an engine that predates any of these changes, cutting short the turn and its commands:

- telemetry, traces, or a category of content capture turned off
- a different inference provider, provider address, or `otlpEndpoint`
- a host removed from `allowedEgressHosts`, or more blocked in `disabledBuiltinTools`

The user opens the session to continue under the new settings. An administrator who must be certain that an engine has stopped should end it manually.